**If I reload my VS Code window, do I lose the /btw side questions I asked Claude Code? And how would I wipe them on purpose?**

A reload won't lose them. In the Claude Code VS Code extension (v2.1.227 or later), questions you ask with `/btw` outside the main conversation history are collected into a thread in the side question panel, and that thread is still there after the window reloads.

Two limits apply. Only the newest 20 exchanges are kept, and stored threads expire according to the `cleanupPeriodDays` schedule. That expiry happens as long as Claude Code can safely determine the retention period.

When you want a thread gone right away, use the trash icon in the side question panel; one click clears it.